**`cache_control` on a content block**

`"cache_control": {"type": "ephemeral"}` places a prompt caching breakpoint on a Claude API content block; prompt caching avoids reprocessing the same prefix on every call. Because the key sits on a block, the Claude Cookbook's latency optimization notebook caches a system prompt by passing `system` as a list containing a text block, instead of a plain string. Its Python helper `cached()` copies a block and adds the breakpoint.

```python
def cached(block):
    """A copy of a content block with a cache breakpoint on it"""
    return {**block, "cache_control": {"type": "ephemeral"}}

system = [cached({"type": "text", "text": system})]
```